In a multiagent session on Claude Managed Agents, several agents may call the same MCP server, and all of them belong in the list if you authorize by agent ID. An inline agent acts under the identity of the session's agent. To cover present and future agents at once, register the ID of the workspace where the sessions run, the workspace ID. Either value might be needed while registering your issuer URL for workload authorization grants (Claude API beta, available by request). Afterward, start a session that references the vault, just like any other vault.